**Plugin tools stop working after a label edit**

Marit administers Claude Desktop on 3P for a shipping company. After she edited the list of sensitivity labels in the managed configuration, two complaints arrived together: Microsoft 365 had disappeared from settings, and the tools from the planners' plugins no longer ran.

Both symptoms trace to the entry for the local Microsoft 365 connector, the built-in server that calls Microsoft Graph from each device. Claude Desktop rejects that entry during configuration parsing when its `sensitivityLabels` list isn't valid, which removes the connector from settings. If the entry with the invalid list was the only entry in `managedMcpServers`, as in Marit's configuration, the app also blocks the tools of every plugin's MCP servers until the list is fixed.

Marit doesn't need to troubleshoot the plugins. She finds the line in `main.log` naming the dropped entry and repairs the `sensitivityLabels` list.